The Coursera connector for Claude does more than look up content, according to its listing in the Claude marketplace. The listing says that the connector goes "beyond simple search" by dynamically generating real-world practice scenarios, and it gives professional role plays as an example. These scenarios are described as grounded in verified learning material, and the listing says they make active learning a native part of the user's day.